**A strict header filter and the larger window**

Network engineer Abena configured her company's LLM gateway to refuse any header value that it doesn't know. Now the desktop team wants to give Claude Desktop users a 1M-token context window and asks whether her filter needs a change.

It does in two cases: when the administrator uses `supports1m`, or when the model is marked as supporting 1M tokens in the gateway's model list. The gateway then has to accept this value in the `anthropic-beta` request header:

```
anthropic-beta: context-1m-2025-08-07
```

Rejecting it has consequences. After a `400` whose message contains `context-1m-2025-08-07`, the session resends without the value and assumes a 200K-token window. After a `400` containing only the gateway's own text, the session keeps the value and the user's first message fails.